**Besides the `anthropic` line, what should I grep for in my requirements files?**

*First major-version bump I've handled: `anthropic` Python SDK, 0.x to 1.x.*

Two sets of pins need review. The first is every `anthropic` entry in manifests and lockfiles, such as `pyproject.toml`, `requirements*.txt`, `Pipfile`, `uv.lock` or `poetry.lock`. Rewrite the requirement in the file's existing style, for example `anthropic>=1,<2`, then regenerate the lockfile with the project's own tool.

The second is the aiohttp adapter package, which you should search for under both spellings:

```bash
rg -n -F "httpx-aiohttp"
rg -n -F "httpx_aiohttp"
```

If that package is pinned only so `DefaultAioHttpClient()` works, remove it. In 1.x the aiohttp transport ships inside the SDK, and the `aiohttp` extra installs only `aiohttp`.